Before starting several Claude Code instances on separate tasks, an engineer should have in place the file that every one of those sessions reads, which is CLAUDE.md. It is the prerequisite for working with parallel sessions. A second aid reduces how closely the engineer has to watch each stream. A session able to check its own work calls for less oversight, and the feedback loop is what gives a session that ability.